**What a memory-enabled Claude Code subagent finds in its system prompt**

Once a Claude Code subagent has persistent memory turned on (the `memory` field set, with auto memory enabled), its system prompt gains two things. One is guidance on how to read and write its memory directory. The other is an excerpt capped at 200 lines or 25KB, whichever comes first, taken from the start of a file in that directory named `MEMORY.md`. The subagent is also told to curate that file when it exceeds the cap.